**The sibling subdomain rule for Linked billing apps**

The sibling subdomain rule says that a Linked billing app's homepage on one subdomain gives no coverage to a redirect URI on a neighboring subdomain. With the homepage on `app.example.com`, a redirect URI on `auth.example.com` falls outside the app's domain, because a domain covers only itself and its own subdomains. A homepage on `example.com` takes in both hostnames. The rule is part of Claude Platform OAuth, currently in beta.